Hana maintains an internal Agent SDK application that launches Claude Code for a data team. She wants a token held in an environment variable to be masked in sandboxed commands, so her app passes that instruction at startup. It has no effect.

What her app passes at startup are parent settings, which Claude Code merges on managed machines where the administrator deployed `parentSettingsBehavior: "merge"`. Parent-supplied `sandbox.credentials` entries are forwarded in stripped form. An `envVars` entry with `mode: mask` is not forwarded at all, which explains why her entry did nothing. Through `envVars` entries, `deny` is the only restriction that parent settings can express.

Hana can change the entry to `deny`. Claude Code forwards a parent-supplied `deny` entry with only its `path` or `name` and the mode, so any other fields she adds to it are left behind.